`STATIC_CAR_INSURANCE` and `STATIC_ELECTRIC_CAR_INSURANCE` are Python string constants in Anthropic's Acme Insurance example of a customer support agent built on the Claude API. Each holds the information for a single product and lives in the application's `config.py` file. The first lists car coverages such as liability and collision. The second describes electric vehicle protection such as battery systems and home charging equipment. The example defines them separately instead of writing one monolithic prompt, and joins them with the other prompt parts later.

```python
STATIC_CAR_INSURANCE = """
<static_context>
Car Insurance Coverage:
...
</static_context>
"""

STATIC_ELECTRIC_CAR_INSURANCE = """
<static_context>
Electric Car Insurance:
...
</static_context>
"""
```